Where to create end-customer user profiles depends on which cloud platform carries the Claude requests. For Microsoft Foundry traffic, the profiles belong in a Claude API organization. With Vertex AI or Amazon Bedrock, a team may pick either a Claude API organization or an organization on Claude Platform on AWS. A team that sends requests through both Vertex AI and Foundry, for example, could use Claude Platform on AWS for the Vertex AI profiles, but needs a Claude API organization for the Foundry ones.